A plant manager has a batch of rejected brackets and wants to know which questions an investigation should put to the data before anyone settles on a cause. Anthropic's Claude for Manufacturing plugin, published in the anthropics/claude-plugins-official repository, answers this in its root-cause-capa skill. The skill's reference file, `pattern-checks.md`, defines four pattern checks. The first is SPC (statistical process control) drift on the relevant characteristic, which asks whether the measurements were moving. The second is clustering, which asks whether failures group by material lot, shift, operator, machine or cell, or position relative to a tool change. The third is correlation with a maintenance event shortly before the failures began. The fourth is recurrence, which asks whether the problem has appeared before. Each check is calculated in code, and the skill interprets the result. The plugin is a reference implementation and is not actively maintained.